Tobias has just taken over the Claude account for a mid-sized architecture studio. A project lead asks him to check what the browser extension is allowed to do, and he is not sure where to look or whether his plan offers any such controls.

The Claude in Chrome admin controls are what he needs, and they are available for Team and Enterprise plans. Claude in Chrome is the browser extension that lets Claude read, click and navigate websites for users. To manage it for the studio, Tobias signs in to Claude with an Owner or Primary Owner account, then navigates to Organization settings > Claude in Chrome, which is at claude.ai/admin-settings/browser-extension. From that page he can turn the extension on or off for the organization.